The Wealthbox connector, according to its Claude marketplace listing, lets a user ask Claude to prep for a client meeting, follow up on a deal or update a record. The listing says that Claude "works directly against your live CRM data" when handling such requests. Wealthbox is the CRM for financial advisors and wealth management firms whose data the connector brings into Claude.